Does your self-hosted Claude Managed Agents deployment make access decisions through an authorization service that you run yourself? If so, using files means extending that service's rules. The Files API, in preview on self-hosted servers, lets clients upload images and documents for agents, and it has its own group of authorization actions that your service must handle. Their names begin with `file:`, as in `file:attach` and `file:get`.